A graduate student writing simulation code for her lab likes the idea of several pieces of work running side by side, but she has seen group efforts go wrong when one person learns something and the others never hear of it. She wonders whether simultaneous work by Claude would be siloed in the same way.

Claude Code's redesigned projects have a shared project memory. Claude runs parallel threads in such a project, meaning separate lines of work going at once, and Anthropic states that every thread adds to and draws from that shared memory. The flow runs in both directions and covers all threads: each one contributes to the memory, and each one takes from it. Anthropic announced the redesigned projects in beta on September 17, 2026, for select Pro and Max Claude Code users.